**Are the tracked changes Claude puts in a contract real ones that my colleagues and I can accept or reject? How does it even add them?**

They are real tracked changes. Claude can write a script that programmatically inserts both the tracked changes and the comments into the contract file. What you receive is an editable document: you can see exactly how the language changed, go through the suggested edits accepting or rejecting each one, and share the markup with your team. To be sure you get this and not a summary of edits, ask Claude explicitly for "a redlined Word document with tracked changes and margin comments."